An engineer building a documentation generator in Java needs to tell an agent three things: where a customer's code lives on GitHub, which folder it should appear in, and which token grants access. He has been writing all three into the prompt.

Claude Managed Agents, reached through `client.beta()` in the Java SDK, has a typed class for this. `BetaManagedAgentsGitHubRepositoryResourceParams`, in the package `com.anthropic.models.beta.sessions`, describes a GitHub repository resource, which is a repository mounted into a session. Its builder has one method for each of his three values:

```java
import com.anthropic.models.beta.sessions.BetaManagedAgentsGitHubRepositoryResourceParams;

var repo = BetaManagedAgentsGitHubRepositoryResourceParams.builder()
    .url("https://github.com/org/repo")
    .mountPath("/workspace/repo")
    .authorizationToken("ghp_your_github_token")
    .build();
```

`.url(...)` identifies the repository, `.mountPath(...)` sets where it is mounted, and `.authorizationToken(...)` carries the GitHub token. He passes the built object to `.addResource(...)` on `SessionCreateParams.builder()` when creating the session.